The two networking layers in Claude Managed Agents must both cover a domain before a request carrying an `environment_variable` vault secret can succeed. The credential layer is `networking.allowed_hosts` on the credential, and it determines which requests use the secret. The environment layer is the environment's own networking setting, and it determines which requests are allowed: either it is `unrestricted`, or the host appears in the environment's `allowed_hosts`. Leaving the domain out of either layer makes the secret-substituted request fail.